**Questions and Answers on the cash-flow-snapshot Worked Example**

*Where does the example come from?*
It belongs to the cash-flow-snapshot skill in Anthropic's Small Business plugin, found under `small-business` in the GitHub repository `anthropics/knowledge-work-plugins`.

*Are its customers real?*
The customers, invoices and amounts are illustrative. The scenario is a small services business with QuickBooks and PayPal connected, three active customers, monthly payroll and office rent.

*Does a positive 30-day net mean that payroll is covered?*
The example shows that it may not. Its 30-day window has an expected net (inflows minus outflows) of +USD 600, yet the shortfall risk is as large as the entire payroll. The reason is timing: payroll comes due before the receivables, the invoices that customers still owe, have cleared. The chat summary words the flag this way, with AR standing for accounts receivable and "low-band" meaning the forecast's low case:

```
  • Payroll crunch: USD 22K payroll hits Apr 15; AR receipts don't clear until
    Apr 28–29. Low-band shortfall risk: up to USD 22,000.
```

*What else is in the chat summary?*
Produced at Step 6, it gives the date range, the data sources, the expected, low and high net for the 30-, 60- and 90-day windows, the flagged risks and the confidence band.

*Can the forecast be used alone for a financing decision?*
The summary ends with a disclaimer: the forecast "is not a substitute for accounting advice." It tells the reader to verify with a bookkeeper before making financing decisions.

*Is there a file to keep?*
Besides the chat summary, the example outputs a dated XLSX workbook with Summary, Detail and Risks sheets.